Finding the cryptographic libraries, algorithms, and certificates in an organization's code and configurations takes a lot of searching, and the resulting list has to be updated as systems change. Much of that search, and the work of keeping the list current, can be handed to AI agents. That is the view of Michael Moore of Anthropic, who described it as part of the post-quantum cryptography project in his December 18, 2026 article "Seven security projects for defenders to start now."